Two supporting jobs in Anthropic's Deal Desk workshop app (repository anthropics/cwc-workshops) sit outside the route handlers. One is providing an Anthropic client and reading the IDs that the `bin/` provisioning scripts write to `.env`; that lookup lives in `lib/anthropic.ts`. The other is turning Claude Managed Agents events into the messages shown in the chat, which is done by the event reducer in `lib/chat.ts`.